Before writing any application code, Ben wants a quick terminal check that his new admin key can see the Claude add-ons created at his publishing company, a Claude Enterprise organization.

One curl call to the List Plugins endpoint of the Claude API, `GET /v1/organizations/plugins`, does it:

```bash
curl https://api.anthropic.com/v1/organizations/plugins \
    -H 'anthropic-version: 2026-10-21' \
    -H "Authorization: Bearer $ANTHROPIC_API_KEY"
```

The key travels as a bearer token in the `Authorization` header, read from the `ANTHROPIC_API_KEY` environment variable. It can be an Admin API key with the `read:plugins` or `read:org_audit` scope, or a Compliance Access Key with `read:compliance_org_data` while the Compliance API is enabled. The `anthropic-version` header is needed because the request omits the optional `anthropic-beta: ce-plugins-2026-09-01` header. Claude Platform (Claude Console) organizations and organizations with HIPAA readiness enabled have no access to the Plugins API.